Halfway through a conversation in a travel-planning app, a user drops in a second itinerary. The app currently throws away the agent's session and starts another with both files attached.

No restart is required. Claude Managed Agents (beta) has a session resources API that adds files to a session after it has been created. After uploading the itinerary through the Files API, the Python code is:

```python
resource = client.beta.sessions.resources.add(
    session.id,
    type="file",
    file_id=file.id,
)
print(resource.id)  # "sesrsc_01ABC..."
```

Two IDs are in play. The `file_id` names the uploaded file, while the returned resource, which represents the attachment to this session, has its own `id` (`ID` in C# and Go). The app should keep that resource ID, or list the session's resources to find it again, because deleting the file from the session uses it.